A screen share that is not visible in a Windows app using the Zoom Video SDK is traced, in the Zoom plugin's screen share guide, to calling `user->GetShareCanvas()`. The user object is never the right place to obtain the share canvas. The fix, which the guide also gives as its key takeaway, is to take the canvas from the share action that arrives with the `onUserShareStatusChanged` callback, an `IZoomVideoSDKShareAction*`, and subscribe through it:

```cpp
pShareAction->getShareCanvas()->subscribeWithView(...);
```